Grace's project tracker links each ticket to a note in a memory store on Amazon Bedrock by saving the note's location, such as `/projects/foo/notes.md`. The team plans to reorganize those locations, and she expects every saved link to go stale.

In the Claude API's beta memory endpoints on Amazon Bedrock, the stable reference is the ID. A memory, returned as a `BetaManagedAgentsMemory` object, is a text document at a path inside a memory store. To retrieve, update or delete one, you pass the memory's ID, and that ID stays the same when the path changes.

Grace switches her tracker to save the `id` field from the response of the Create a Memory call, `POST /anthropic/v1/memory_stores/{memory_store_id}/memories`. After the reorganization, each ticket still points to the same memory under its new path.